**Q: We preinstall Claude Code and the SSH helper on our remote hosts ourselves. I've been told the versions must match exactly or Claude Desktop can't use them. Still true?**

An exact match stopped being the only option on third-party deployments. Claude Desktop v19.39161.1 (2026-12-17) changed the managed setting `sshHostProgramsPreinstalled` so that, where an SSH host lacks the exact versions, Claude uses older copies from the folder that the administrator fills. The fallback came with limits. Claude Code can be up to ten versions older, but not older than 2.1.347. The SSH helper has to come from the December 15, 2026 release or later. Both Claude Code limits apply at once, so check your copies against each.